Sparse pages, charts grouped at the end and charts that are only referenced are three listed pitfalls in assembling an equity research initiation report. The remedies are numeric and positional: aim for 60-80% page density with text and visuals together on each page, add a chart every 200-300 words, put a chart directly after the paragraph covering its topic, and embed the image in the document. Anthropic's initiating-coverage skill sets these rules in its Task 5 (Report Assembly) reference, kept in the anthropics/financial-services repository.